Charts that Aisha generates in her terminal don't always display, and her colleagues want the numbers in something they can simply open. The eval-audit-and-sweep skill in Anthropic's anthropics/cwc-workshops repository has Claude emit a self-contained `sweep_report.html` in addition to the three PNG plots from a model-and-parameter sweep. The file holds the per-cell data table, where a cell is one model-and-parameter combination, and the three plots inlined as base64 `<img>` tags. The skill's reasoning is that terminal image rendering is unreliable across harnesses and clients, while an HTML file opens in any browser and is trivial to share. It describes the change as small: write each figure to an `io.BytesIO` buffer, encode it with `base64.b64encode`, and place the result in the tag:

```html
<img src="data:image/png;base64,...">
```